# Worked example: a validated flight search in Python

A travel app wants Claude to call a flight search function with arguments of the right type. Strict tool use on the Claude API does this: setting `"strict": True` at the top level of a tool definition makes the input follow the tool's `input_schema`. This request uses the Python SDK and `claude-opus-5-6`:

```python
client = Anthropic()
response = client.messages.create(
    model="claude-opus-5-6",
    max_tokens=1024,
    messages=[
        {
            "role": "user",
            "content": "Search for flights to Tokyo departing June 1, 2026",
        }
    ],
    tools=[
        {
            "name": "search_flights",
            "strict": True,
            "input_schema": {
                "type": "object",
                "properties": {
                    "destination": {"type": "string"},
                    "departure_date": {"type": "string", "format": "date"},
                    "passengers": {
                        "type": "integer",
                        "enum": [1, 2, 3, 4, 5, 6, 7, 8, 9, 10],
                    },
                },
                "required": ["destination", "departure_date"],
                "additionalProperties": False,
            },
        }
    ],
)
```

Each property shows a different kind of constraint. `destination` is a plain string. `departure_date` adds `"format": "date"` to a string type, and `passengers` uses `enum` to limit an integer to the values 1 through 10. Only the first two appear in `required`, so `passengers` is optional even under strict mode.

The app can grow into a multistep trip planner by adding more tools to the `tools` array, such as a `search_hotels` tool. Every definition gets its own `"strict": True`, its own `input_schema` and `required` list, and `"additionalProperties": False`.

Check the stop reason before calling your functions, because the schema guarantee applies when it is `tool_use`. If the response instead stops with `schema_enforcement_failed`, a rare result of a call that didn't match, discard it without running any call in it.